`NoMatchingPatternError` is what Ruby raises when a `case … in` receives a value that none of its arms match. For that reason, pattern matching on an API value in the Anthropic SDK for Ruby, such as an event or a content block, needs an `else` or catch-all arm that passes the value along. Its absence is an Important finding in the repository-specific rules of REVIEW.md in anthropics/anthropic-sdk-ruby.